A museum technician, Tomás, built an MCP server with a tool that loads new audio guides onto forty handsets, one after another. When Claude Code runs the tool, the call ends partway through, so Tomás has been feeding it five handsets at a time by hand.

The workaround isn't needed. An MCP tool can send progress updates, whose formal name is progress notifications. Each one is a brief message reporting how far the tool has come, such as how many handsets are loaded so far. Every update that Claude Code receives starts its wait over, so a tool that keeps sending them until its work is done won't time out in Claude Code.

The Claude app behaves differently. It caps the total time of a tool call, at four minutes for a remote MCP server on web and desktop, so updates alone aren't enough there.